**Is it safe to resend a plugin installation-setting write after a 503?**

*I'm wary of retrying POSTs. The response had an `x-should-retry` header. Claude Enterprise Plugins API.*

Yes, in this case. When several installation-setting writes for the same plugin arrive at once, the server processes them one after another and can answer some with `503` instead of applying them. That response carries `x-should-retry: true`, and the write is safe to repeat. Wait a second or two, then send it again.

Better still, send a plugin's writes one at a time. In the Python SDK, with `group_ids` holding `rbac_group_` IDs:

```python
for group_id in group_ids:
    client.organization.plugins.installation_settings.update(
        group_id,
        plugin_id="plugin_01Hq3vX8kZcN2mB7pR4tY9wL",
        installation_preference="available",
    )
```

These writes require an Enterprise Admin API key with `write:plugins`.